**Handler, interceptor, middleware: C#, Java, Go and PHP refusal fallback names**

`BetaRefusalFallbackHandler` (C#), `BetaRefusalFallbackInterceptor` (Java), `betafallback.BetaRefusalFallbackMiddleware()` (Go) and `RefusalFallbackMiddleware` (PHP) are the Claude SDKs' beta components that retry a refused request on fallback models. Each pairs with a state object:

- C#: `BetaFallbackState.Create()`, applied with `using (state.Use())`.
- Java: `BetaFallbackState.create()`, applied with `RequestOptions.builder().fallbackState(state)`.
- Go: `&betafallback.BetaFallbackState{}`, applied with `betafallback.WithBetaFallbackState(state)`.
- PHP: `new BetaFallbackState()`, given as the `fallbackState` request option or as the constructor's `state`.